**Reading `anthropic-ratelimit-requests-remaining` and its companions**

`anthropic-ratelimit-requests-remaining` gives the budget left in the current window on Claude Compliance API responses. Beside it, `anthropic-ratelimit-requests-limit` is the per-minute budget and `anthropic-ratelimit-requests-reset` is the RFC 3339 timestamp when the window resets:

```http
anthropic-ratelimit-requests-limit: 600
anthropic-ratelimit-requests-remaining: 0
anthropic-ratelimit-requests-reset: 2026-04-21T14:38:25Z
```

The headers appear once your API key authenticates and let a client throttle before it receives a 429. They describe the shared budget, except that Security posture and the remote session list with `order_by=updated_at` can report their own limit instead.